A news publisher's deployment script turns Claude off in the #breaking-news Slack channel through the Claude Tag API, which is in beta for Claude Enterprise organizations only. On Tuesday an editor turns Claude back on in claude.ai, and the developer notices only on Friday, when the script next runs.

What happened is the expected behavior while Claude Tag read-only mode is off. A person's change stands until the pipeline (the scripts or Terraform configuration calling the API) sets the value again. Running the script more often would only shorten the gap.

Read-only mode, an organization setting that limits manual changes in claude.ai and Slack, removes the gap for this case. While it is on, claude.ai refuses the editor's attempt to turn Claude on. The developer should ask an organization owner to enable **API / Terraform read-only mode** in claude.ai.